**I'm new to batching on the Claude API. My code edits old messages before resending the conversation, and I haven't configured anything about thinking block mismatches. What happens to those thinking blocks in a batch?**

On models with preserved thinking, such as `claude-opus-5-6`, each thinking block is checked against the content that came before it. This is called the prefix check, and editing an earlier message makes the later blocks fail it.

The setting that controls the outcome is `thinking.block_binding.prefix_mismatch_behavior`. For a Message Batches item that doesn't set it, there are two possible results: the API drops the invalid thinking blocks, or, on some models, it can let them through. Neither result is the 400 "bound to a different conversation" error. Since the handling depends on the model, don't assume that an unset item always has its invalid blocks dropped.